`admin` and `default` are example names for the two `ant` CLI profiles to keep when doing organization administration on the Claude API. The first is dedicated to privileged work, and the second is unprivileged and handles day-to-day inference. Choose between them per command:

```sh
ant --profile default models list
ANTHROPIC_PROFILE=default ant models list
```

One side effect needs attention: a login that names a profile makes it the active profile as well. After a privileged login, switch back to another profile with `ant profile activate <name>`.